`escalation` and `knowledge-management` are skills in Anthropic's Customer Support plugin, which has five skills in total. The `escalation` skill covers escalation tiers, a structured escalation format, impact assessment and follow-up cadence. The `knowledge-management` skill concerns knowledge base articles and covers article structure standards, writing for searchability, review cadence and maintenance.